**`OnSessionJoin` in the Unity Session Join Pattern**

`OnSessionJoin` is the event that the Zoom plugin's Unity Session Join Pattern subscribes to while joining a Zoom Video SDK session. This C# example, from the Zoom plugin for Claude in anthropics/knowledge-work-plugins, attaches a handler named `HandleSessionJoin` with the `+=` operator. The subscription comes after `Initialize` and before `JoinSession`:

```csharp
zoomSdk.Initialize(initParams);
zoomSdk.OnSessionJoin += HandleSessionJoin;

zoomSdk.JoinSession(sessionName, userName, token);
```